`default` and `slack_default` are two of the read-only blocks under `sources.instructions` and `sources.model` in `anthropic_beta_claude_tag_slack_channel`, the Anthropic Terraform provider's resource for a Slack channel set up for Claude Tag. Both are typed as Attributes and each has a nested schema heading on the reference page, but no nested attributes are documented for either one.

```text
sources.instructions.default
sources.instructions.slack_default
sources.model.default
sources.model.slack_default
```